A podcast show-notes generator gives its backup model custom settings that differ from the main request. The model is a permitted one and every field name is supported, yet the Claude API responds with a 400 `invalid_request_error` of this form:

```text
the effective fallback request for '{entry}' is invalid with `fallbacks[].{field}` overridden: {reason}
```

This comes from server-side fallback, the beta (header `server-side-fallback-2026-07-01`) that retries a refused request on another model. The effective fallback request is the original request with the `fallbacks` entry's settings applied to it. Here that combination isn't valid for the fallback model.

The message carries what the developer needs: `{entry}` identifies the entry, `{field}` is the overridden setting, and `{reason}` describes the problem. Changing the entry's field as `{reason}` says resolves the error.